**Hashing an MCPB artifact before publishing**

Running `openssl dgst -sha256` on a packaged server file yields its SHA-256 hash, and an author publishing an MCPB artifact to the MCP Registry (currently in preview) cannot skip that value. For a file named `image-processor.mcpb`:

```bash
openssl dgst -sha256 image-processor.mcpb
```

The resulting hash goes into the package entry of `server.json`, which must carry it under the property `fileSha256`:

```json
"fileSha256": "fe333e598595000ae021bd27117db32ec69af6987f507ba7a63c90638ff633ce"
```